Sam volunteers for a neighborhood emergency group and built a Model Context Protocol (MCP) server that relays weather warnings. Some results contain `null` where the safety advice should be, although he set defaults for fields that the response leaves out.

His defaults never run because the keys are present. The National Weather Service API sends nulls for these alert fields and does not omit them, so a default that only applies to missing keys would not fire. The `get_alerts` tool in the official weather server example for the TypeScript MCP SDK uses the `??` operator, which catches those nulls:

```typescript
const alerts: Alert[] = (alertsData.features ?? []).map((feature) => ({
  event: feature.properties.event ?? "Unknown",
  area: feature.properties.areaDesc ?? "Unknown",
  severity: feature.properties.severity ?? "Unknown",
  description:
    feature.properties.description ?? "No description available",
  instructions:
    feature.properties.instruction ?? "No specific instructions provided",
}));
```

`alertsData` is the parsed API response, and `Alert` is the type of one result item, with five string fields.